**`research_agent.query()` and `receive_response()` on `ClaudeSDKClient`**

On a `ClaudeSDKClient` from the Claude Agent SDK for Python, the `query()` method sends a prompt and `receive_response()` yields messages until the agent completes. Each turn pairs one awaited `query()` with one `async for` loop:

```python
from claude_agent_sdk import ClaudeAgentOptions, ClaudeSDKClient

messages = []
async with ClaudeSDKClient(
    options=ClaudeAgentOptions(model="claude-opus-5-5", allowed_tools=["WebSearch"])
) as research_agent:
    await research_agent.query("What are the top AI startups?")
    async for msg in research_agent.receive_response():
        messages.append(msg)

    await research_agent.query("How are they funded?")
    async for msg in research_agent.receive_response():
        messages.append(msg)
```

Because both turns run in the same `async with` block, the second one remembers what the first produced.